`Anthropic\Core\Exceptions\APIException` is the parent class of the exceptions that the Anthropic PHP SDK throws when a call to the Claude API fails. The SDK throws a subclass of it in two situations. One is that the SDK can't connect to the API. The other is that the API returns an error response with a 4xx or 5xx status code.